Anthropic's Verification Portal lists the terms for offering zero data retention (ZDR) to your own customers under **Platform Zero Data Retention terms**, at https://portal.anthropic.com/programs/platform-terms. Organizations on Claude Platform on AWS or Claude Models on Google Cloud (Anthropic managed) open the portal from the Claude Console. If you accepted ZDR terms in the past, ask your account team whether new ones must be accepted. When no terms appear, ask the account team, or the Anthropic sales team if you have none, whether you can offer ZDR, which terms apply, and how to accept them.